**`ANTHROPIC_WORK_SECRET` in a spawn script**

`ANTHROPIC_WORK_SECRET` carries the per-session credential that a worker in a self-hosted Claude Managed Agents container uses, for memory stores too. `ant beta:worker poll --on-work` doesn't set it. The command calls the spawn script once per claimed work item with the item as JSON on stdin, and the script extracts and exports the secret:

```bash
#!/bin/bash
ANTHROPIC_WORK_SECRET="$(jq -r '.secret // empty')"
export ANTHROPIC_WORK_SECRET
exec docker run --rm \
  -e ANTHROPIC_SESSION_ID -e ANTHROPIC_WORK_ID -e ANTHROPIC_ENVIRONMENT_ID \
  -e ANTHROPIC_BASE_URL -e ANTHROPIC_WORK_SECRET \
  my-sdk-worker-image
```

The secret goes only into the sandbox serving that session and must never be logged.